**Which Compliance API 400s break the "fix it and resend" pattern?**

Two do, and both announce themselves in `error.details.error_code`. The code `transcript_page_read_limit_exceeded` means a page of a session's transcript is too large to read, and the same request must not be sent again. The code `api_key_not_restricted_to_organization` means the key is the problem, and the fix is creating a new key. In Python, with the parsed JSON in `body`:

```python
code = body["error"].get("details", {}).get("error_code")
if code == "transcript_page_read_limit_exceeded":
    ...  # do not resend this request
elif code == "api_key_not_restricted_to_organization":
    ...  # create a new key
```

For other 400s from the Claude Compliance API, correct the request, or enable the API if the message says it is off, then resend.